**To dodge the extra tokens on Claude Haiku 5.5, could I switch my routing step to a Claude 4.7 or later model and get my Claude Haiku 4.5 counts back?**

No, because the increase comes from the tokenizer, and those models share it. Claude Haiku 5.5 and Claude 4.7 and later models all use the same newer tokenizer, which is the component that breaks text into tokens. Every model on that tokenizer produces approximately 30 percent more tokens than Claude Haiku 4.5 for the same input text. How much more depends on the text itself, so one prompt can grow by a different percentage than another. Whichever of these models handles your routing step, counts taken on Claude Haiku 4.5 won't describe it, and the prompts need fresh counts.